**I renamed my MCP server from "gh" to "github" in a Java Managed Agents definition. Is there another spot I should change?**

There is one: the MCP toolset. An agent that declares an MCP server also adds a toolset for it with `.addTool(...)`, and the toolset's `mcpServerName` uses the same name that was given to the server. After your rename, both should read `"github"`:

```java
import com.anthropic.models.beta.agents.BetaManagedAgentsMcpToolsetParams;
import com.anthropic.models.beta.agents.BetaManagedAgentsUrlMcpServerParams;

// on AgentCreateParams.builder():
.addMcpServer(BetaManagedAgentsUrlMcpServerParams.builder()
    .name("github")
    .url("https://api.githubcopilot.com/mcp/")
    .build())
.addTool(BetaManagedAgentsMcpToolsetParams.builder()
    .mcpServerName("github")
    .build())
```

As the imports show, the Anthropic Java SDK keeps both classes in one beta package, `com.anthropic.models.beta.agents`.